The assistant message that an on-demand compaction request returns is a substitute for history. On-demand compaction is a Claude API beta (header `compact-2026-09-04`) that summarizes a conversation when the application sends the `compaction` parameter. Every message that request carried is removed, and the returned message stands in their place. Its `compaction` block has a readable `content` summary and a `signature`, and both are resent exactly as received. The API places the summary where the block sits and hands all later messages to Claude without altering them.

```python
# summary: the response to the compaction request
history = [{"role": "assistant", "content": summary.content}]
```